A nonprofit that wants reduced pricing, free training, a partner network, and skills and plugins for tasks such as hiring, marketing and fundraising can get them together in one Anthropic offering, Claude for Nonprofits. In Anthropic's description, the discount is only one part of it. The underlying AI is the frontier AI used by the world's largest organizations, built with nonprofits and arranged around the way they operate.